Routing URL actions and handoff payloads is a job for the Android app that hosts Zoom Virtual Agent in a WebView, and it is listed directly after callback handling. For those callbacks, the app relies on `@JavascriptInterface`. The virtual-agent skill in the Zoom plugin for Claude gives these two tasks as steps five (callbacks) and six (routing) of its Android WebView lifecycle.